**Filling a home care shift is basically a transaction, so Zingage's AI doesn't need to care about how callers feel, does it?**

Zingage's CEO, Victor Hunt, argues the opposite in Anthropic's case study on the company, whose home care agents run on Claude. He points to the state of the people on the line: "Caregivers calling out are often stressed, embarrassed, or dealing with a genuine emergency, and clients' family members are scared." His conclusion is that handling the scheduling request alone falls short. In his words, "The AI has to meet people where they are emotionally, not just process a transaction."